**The "Report structure" template example for Agent Skills**

"Report structure" is a sample heading for an inline output template in an Agent Skill's `SKILL.md`, the file with the skill's core instructions. One line tells the agent to use the template while adapting it to the analysis, and a markdown block with placeholders follows for a title, an executive summary, findings and recommendations:

````markdown
## Report structure

Use this template, adapting sections as needed for the specific analysis:

```markdown
# [Analysis Title]

## Executive summary
[One-paragraph overview of key findings]

## Key findings
- Finding 1 with supporting data
- Finding 2 with supporting data

## Recommendations
1. Specific actionable recommendation
2. Specific actionable recommendation
```
````